A design reviewer checks decks before they go to clients, and she needs to know which text sizes to expect on a company profile that Claude built. The fsi-strip-profile skill, from the investment-banking plugin in Anthropic's anthropics/financial-services repository, gives a font size table and says to use its exact values.

Slide titles are 24pt bold in the company brand color. Quadrant headers, the headings of the four blocks on the first page, are 14pt bold. Body and bullet text is 11pt in regular weight. Table text is 10pt, or 9pt for dense tables. Chart labels are 9pt and should be short, and source or footer text at the bottom of the slide is 8pt. If she finds slightly smaller text, overflow may explain it: when text overflows, the skill tells Claude to reduce the font size by 1pt and re-render.